**Q: I ran `claude purge` on my project, so the screenshots I pasted into those Claude Code sessions are gone too, correct?**

They are not removed by the purge. Images you pasted or attached in a project's sessions live in Claude Code's temp directory, and `claude purge` doesn't remove them. The same goes for each session's scratchpad, the per-session directory that Claude uses for temporary files such as drafts and helper scripts: it sits in the temp directory too, so the purge leaves it.

The images are cleaned up by a different mechanism. Claude Code's retention sweep, its age-based cleanup, deletes them once they are older than the `cleanupPeriodDays` setting. The temp directory is `/private/tmp/claude-<uid>/` on macOS, `/tmp/claude-<uid>/` on Linux (or `$TMPDIR/claude-<uid>/` when `$TMPDIR` is set), and `%TEMP%\claude\` on Windows.